Some settings cannot drift once a conversation runs as a message thread (beta) on the Claude Messages API. An agent loop cannot swap its `model`, alter `thinking` or `tool_choice`, or adjust `output_config` or `context_management` between turns of the same thread. It also cannot change the top-level `cache_control`, the `skills` listed in `container`, the set of `anthropic-beta` values, or `mcp_servers` apart from the authorization token of each server. Settings that must stay identical from the create request onward are called the thread's fixed fields.